Public list rates are the yardstick when Claude Managed Agents (beta) limits a session's spending. Everything a session uses is priced at those rates and added to a running total called the list cost. A developer who names a ceiling for that total gets a session that stops sending new model requests when the ceiling is reached. The ceiling, given in US cents, is the `max_list_cost` value, and it sits inside the optional `budget` object supplied in the request that creates the session.